The Calendar reference of the Zoom plugin, a partner-built Claude plugin in anthropics/knowledge-work-plugins, carries a caution about scopes, the named permissions that an operation requires. According to the file, scope names in the Zoom Calendar API are defined per operation and frequently use granular names. It tells developers to check the Zoom API Hub operation page for the exact scopes before implementation.